**Vault URI, key name and tenant ID for Claude CMEK**

The vault URI, the key name and the tenant ID are the three Azure values required to register an Azure Key Vault key as a customer-managed encryption key (CMEK) in Claude Platform or Claude Enterprise. Whoever adds the key in Claude needs all of them. The URI and the tenant ID come from `az keyvault show`, which exposes them as `properties.vaultUri` and `properties.tenantId`. The key name is the one chosen when the key was created.